Rosa runs IT for a logistics company on Claude Enterprise. Finance gave her one monthly figure for Claude, but warehouse planners, engineers and one very busy data scientist clearly need different amounts, and she worries that generous individual limits could add up past the finance figure.

Claude Enterprise spend caps handle this with three levels, from widest to narrowest. The organization ceiling is the total the organization can draw in a given month. Group caps are per-member limits that every member of a group inherits. Per-member overrides give one specific member their own limit, set above or below their group's number.

Rosa enters the finance figure as the ceiling, gives planners and engineers separate group caps, and sets an override for the data scientist. No group cap or override lets anyone draw beyond the organization ceiling, so the finance figure holds.